**`.spec.replicas` conflict during `helm upgrade cma`**

`.spec.replicas` is the field over which a conflict can stop the Helm upgrade that moves self-hosted Claude Managed Agents sandboxes on Kubernetes to `gateway` egress mode. If the upgrade halts this way, scale the dispatcher to one replica and repeat the upgrade:

```bash
kubectl -n cma scale deployment cma-dispatcher --replicas=1
helm upgrade cma kubernetes/chart --namespace cma -f cma-values.yaml --wait
```